**`private, max-age=604800, immutable` versus `private, no-store` in the transparency log**

`Cache-Control: private, max-age=604800, immutable` is the header on full tiles and full entry bundles from the Compliance API's Access Transparency transparency log (beta). A tile holds Merkle tree hashes and an entry bundle holds leaf bytes, and neither changes once it is full. `Cache-Control: private, no-store` is the header on every other response from the log, including checkpoints, proofs, keys, partial tiles and errors. The log itself is a signed, append-only record of an organization's Access Transparency events.